**How do I hook the GitHub MCP server up to my Claude Managed Agents agent in Python? I can't see where my token goes in the agent config.**

The token doesn't go there: in Claude Managed Agents (beta), the agent definition carries the server's URL and no authentication token. Two pieces are needed. Declare the server in `mcp_servers`, then add an `mcp_toolset` entry to `tools` whose `mcp_server_name` matches the server's `name`.

```python
agent = client.beta.agents.create(
    name="Code Reviewer",
    model="claude-opus-5-6",
    system="You are a code review assistant with access to GitHub.",
    mcp_servers=[
        {
            "type": "url",
            "name": "github",
            "url": "https://api.githubcopilot.com/mcp/",
        },
    ],
    tools=[
        {
            "type": "agent_toolset_20260401",
            "configs": [
                {"name": "web_search", "enabled": False},
                {"name": "web_fetch", "enabled": False},
            ],
        },
        {"type": "mcp_toolset", "mcp_server_name": "github"},
    ],
)
```

This example pairs the GitHub tools with `agent_toolset_20260401`, with web search and web fetch switched off.